**Comparison: the "get" and "use" tools of the Amplitude connector for Claude**

The Claude marketplace listing for the Amplitude connector names 24 tools, and every name starts with `get_`, `manage_`, `query_`, `render_`, `run_`, `search_` or `use_`. The two largest families are the nine `get_` tools and the seven `use_` tools, which together account for 16 of the 24.

| "get" tools (9) | "use" tools (7) |
|---|---|
| `get_amp_session_replay_info` | `use_amp_ai_visibility` |
| `get_amp_taxonomy` | `use_amp_dashboards` |
| `get_amp_user_data` | `use_amp_experiments` |
| `get_amplitude_agent_analytics_info` | `use_amp_flags` |
| `get_amplitude_charts` | `use_amp_notebooks` |
| `get_amplitude_context` | `use_amp_skill` |
| `get_data_warehouse_destinations` | `use_amplitude_ai_feedback` |
| `get_from_url` | |
| `get_session_replay_timeline` | |

The two families differ in how their names refer to Amplitude. Among the "get" tools, three use the short form `amp`, three spell out `amplitude`, and three (`get_data_warehouse_destinations`, `get_from_url` and `get_session_replay_timeline`) contain neither. The "use" tools are more uniform: six carry `amp`, and only `use_amplitude_ai_feedback` uses the full word.

Session replay appears twice on the "get" side, in `get_amp_session_replay_info` and `get_session_replay_timeline`, and not at all on the "use" side. The segment `ai` appears in two "use" names, `use_amp_ai_visibility` and `use_amplitude_ai_feedback`. Charts are named in a "get" tool, whereas dashboards, experiments, flags and notebooks are named in "use" tools.